**A blog post convinced me to skip the Claude SDK tool runner: it said you're locked into Zod or Pydantic and can't tell when the agent is done. Accurate?**

Both claims are misconceptions. On schemas, TypeScript's `betaTool()` and Python's `@beta_tool` accept raw JSON Schema, so neither library is required. The other SDKs use plain structs, maps or classes.

On finishing, the runner (beta) makes detection easier than a hand-written loop does. Iteration ends when Claude stops calling tools, and the last message it yielded is the final response. Neither point is a reason to write a manual loop. The real reasons include human-in-the-loop approval, custom logging, conditional execution and async tools, which the runner doesn't support.